**Q: Our share of AI-assisted commits climbs every month. That means our rollout is succeeding, right?**

Not on that evidence alone. At Code w/ Claude SF 2026, Fiona Fung, Director of Engineering for Claude Code and Claude Cowork, did list rising Claude-assisted commits among three numbers that engineering leaders should track, next to falling onboarding ramp time and falling PR cycle time. She attached a warning to the commit figure: "don't confuse throughput with success." In her view, throughput is one metric, while the real metric measures the thing the team is trying to solve. She did not dismiss throughput, and said that with the right alignment it can help a team solve problems faster.